**Q: Which GitLab API does `migrate-gitlab-flags` migrate away from, and how does that API authenticate?**

It migrates away from GitLab Feature Flags. The description of the `migrate-gitlab-flags` skill, which is part of the Unleash Feature Flags plugin for Claude Code, calls GitLab Feature Flags "the Unleash-compatible legacy API authenticated with UNLEASH-INSTANCEID". By that description, the API is compatible with Unleash, is considered legacy, and uses `UNLEASH-INSTANCEID` for authentication. The destination of the migration is a modern Unleash v8 server, and the skill inventories the flags and strategies as part of moving the codebase there.